**Q: I'm not a lawyer, and the triage from the ip-legal plugin looks pretty clear to me. What's the risk in acting on it before counsel sees it?**

The infringement-triage skill in claude-for-legal warns about exactly this. It says that acting on a triage without attorney review is how companies end up on the wrong side of fee awards, Rule 11 sanctions, declaratory-judgment actions and, for patents, treble damages. Its idea of "acting" is broad: sending a cease-and-desist, refusing to stop, filing suit, or deciding not to. Choosing to let the matter go therefore falls under the same warning as going on the attack. The skill describes infringement analysis as fact-intensive and legally complex, and its output is a list of flagged factors, not a finding of infringement or non-infringement.